Claude Platform's Verification Portal sometimes verifies a Microsoft Azure subscription without linking it. If your own customers use Claude through your product, don't respond by linking again. Get in touch with your Anthropic account team instead. Nothing in Azure needs to change either, since the verification already confirmed access, so keep the setup exactly as it stands.